**Add the new CA to the tunnel** is the step, done with an Owner (Owner or Primary Owner), that must precede issuing any server certificate from a new certificate authority (CA) on a Claude Enterprise MCP tunnel where you supplied the CA and its key. The old CA's fingerprint is recorded earlier, at the very start, and identifies which CA to revoke at the end. After the certificate check and the proxy's restart or reload, move the new `ca.key` from the directory where you created it into your secrets manager.